Asana AI, the Claude-powered offering from the work management company Asana, gives customers three capabilities according to Anthropic's customer story on Asana. Customers can get AI-driven insights across teams and tools so they can focus on the work that matters most. They can automate tasks and orchestrate complex workflows at scale. They can also use AI that adjusts to their company's changing needs and goals.